**Our finance team wants a monthly invoice for the Claude API, and engineering wants different rate limits. How do we arrange that for our Claude Console organization?**

Contact Anthropic for further information. That is the route for three kinds of needs: custom rate limits, monthly invoicing, and hands-on support. Your finance team's request and your engineers' request both fall on that list, as would a request for hands-on help. The usual way to get started with the Claude API in a Claude Console organization is prepaid billing, in which you buy usage credits for the organization's balance before using the API.